Reading server logs for a language school's booking system, a support engineer sees users return from Zoom with two values in the address. She recognises the authorization code and asks why a string her own app sent earlier has come back too.

That string is the OAuth `state` value, used against Cross-Site Request Forgery (CSRF). In the flow shown by the Zoom plugin, a partner-built Claude plugin in anthropics/knowledge-work-plugins, the user authorizes and Zoom redirects to the app's callback URL with both the code and the same state in the query string. With a state of `abc123`, the redirect is:

```
/callback?code=xyz&state=abc123
```

The app retrieves the state it stored in the user's session and checks `state === sessionState`. It exchanges the code for a token after that equality check passes.